**Why your connected apps went quiet after the move**

Last week Claude could pull from the apps that Helen, a project manager, had linked to her personal account, including an internal tool she had hooked up herself. Since moving into her company's Claude Team organization, none of them respond.

This is expected. When a personal Claude account migrates to a Team or Enterprise organization, connections to apps and services are turned off. Helen reconnects each one from her organization account. Anyone who hasn't moved yet should write down their connected apps first, since the personal account closes afterward and can't be opened to check.

Her internal tool is a custom connector, one she added herself, and those don't move either. She needs to add it again in the organization account, and the organization's policy may not allow it.